**Q: What do I need installed before running the claude-cookbooks classification eval?**

You need node.js and npm on your system. The classification evaluation in Anthropic's claude-cookbooks repository runs on Promptfoo, a tool that orchestrates prompt tests against language models, and Promptfoo depends on those two. Once they are in place, you have a choice: install Promptfoo with npm, or run it directly with npx. The cookbook takes the npx route, so its commands look like this one, which starts the evaluation:

```
npx promptfoo@latest eval
```

Following the cookbook's instructions therefore involves no separate npm install step for Promptfoo itself.